**Unfamiliar `mcp_tool_listing` block at the top of my response. What is it?**

It's the record of the tools an MCP server reported. Under the MCP connector's `mcp-client-2026-09-15` or `mcp-client-2026-11-21` beta header, whenever the Messages API asks a Model Context Protocol server for its tools while producing a response, that response opens with such a block. You get one per server that was asked.

```json
{
  "type": "mcp_tool_listing",
  "mcp_server_name": "example-mcp",
  "tools": [
    {
      "name": "echo",
      "description": "Returns the text it receives.",
      "input_schema": {
        "type": "object",
        "properties": { "text": { "type": "string" } },
        "required": ["text"]
      }
    }
  ]
}
```

`mcp_server_name` says which server answered, and every entry in `tools` carries a `name`, a `description` and an `input_schema`.